Waiting for Claude to ask for a screenshot costs a round trip to the Claude API. In computer use with `computer_toolset_20260801`, this can happen when a batch action (several member `tool_use` blocks in one response) finishes on something other than `screenshot`, for example a `left_click`. To avoid the wait and keep Claude informed of the screen's current state, the application can capture the display itself and add it to the batch's final `tool_result` as an additional `image` block:

```json
{
  "type": "tool_result",
  "tool_use_id": "toolu_01WkoTUvSHDzTBu2xnGk8Ep8",
  "toolset_name": "computer",
  "content": [
    { "type": "text", "text": "OK" },
    {
      "type": "image",
      "source": { "type": "base64", "media_type": "image/png", "data": "iVBORw0KGgo..." }
    }
  ]
}
```